An apartment-hunting service delegates in two ways: some jobs go to an entry that carries no configuration of its own, others to a separately defined neighborhood expert. After a listing site is added mid-conversation, only the first kind can read it.

Claude Managed Agents (beta, header `managed-agents-2026-04-01`) treats the two kinds of entry in the `predefined_agents` list of `subagents` differently in a multiagent session. This entry has no web settings of its own:

```json
{"type": "self"}
```

It follows the current `web_search` and `web_fetch` settings of the session's agent, so it picks up the added site. A listed agent such as the neighborhood expert keeps its own `allowed_domains` or `blocked_domains` as its definition set them when the session was created. Because every allow list must cover a host, a site missing from the expert's own list stays out of its reach.